**Our AI pilot went well and people are excited. Won't that momentum spread adoption across the company by itself?**

Not according to Anthropic's "Enterprise AI Transformation Guide for Life Sciences." It agrees that successful pilots create momentum but says momentum alone won't scale adoption. Its advice is to design pilots that reveal possibilities beyond their immediate scope. The guide calls the effect cross-pollination and gives two examples. When research succeeds with literature synthesis, clinical teams start imagining documentation applications. When drug safety demonstrates adverse-event pattern detection, regulatory affairs envisions faster submission preparation. The guide says this cross-pollination drives organic expansion beyond the initial plan.